**`GET /users/me`, `/users/{id}/sessions` and `GET /users` in PagerDuty**

`GET /users/me` returns the current PagerDuty user and works only with user-token auth. `GET/DELETE /users/{id}/sessions` handles a user's active browser/app sessions and is an admin operation. `GET /users` lists users, with `query` matching name or email, `team_ids[]` filtering by team, and `include[]` accepting `contact_methods`, `notification_rules`, `teams` and `subdomains`. The pagerduty-api skill in Anthropic's claude-tag-plugins repository documents all three.

```
GET /users/me
GET/DELETE /users/{id}/sessions
GET /users
```